`enabled` alone, among the settings of the Claude Tag API (beta, Claude Enterprise organizations only), can be inherited from another workspace of a Slack Enterprise Grid. The channel and its own workspace must both leave it unset. A `true` stored for the same channel under the other workspace then overrides the organization's Slack defaults, and reads with inherited values return it. In channels shared across workspaces, though, Claude might follow the Slack defaults alone, and no response shows when it does.